A security engineer tests her company's applications for flaws with an HCLSoftware tool and hears that the vendor is adding Anthropic's AI to some products. She wants to know whether hers is early in line. If she uses HCL AppScan, it is. Anthropic's October 21, 2026 announcement of its partnership with HCLTech named the first three HCLSoftware products to have Claude embedded. They were HCL BigFix for endpoint management, HCL AppScan for application security testing, and the Actian AI analyst for data and analytics. These were the opening set of the select products in which HCLSoftware, as an Anthropic independent software vendor (ISV) partner, was to embed Claude. Her colleagues who manage endpoints or analyze data would look to BigFix and the Actian AI analyst respectively.